**Seeing an interactive tool's interface before shipping it**

Priya has built an MCP server tool that returns a seat-picker widget for a theater booking service. She has been pasting its HTML into a blank browser page, which shows the layout but tells her nothing about what the widget sends back.

Her tool is an MCP App, meaning a tool that carries UI, and the Apps tab of the MCP Inspector web client is built for testing it. The tab appears when the connected server exposes MCP App tools. It renders the app in a sandboxed iframe served from a separate port and exercises the `ui/*` bridge. Panels below the frame show the view's `ui/message` submissions and its `notifications/message` logs.

```bash
npx @modelcontextprotocol/inspector node build/index.js
```

Priya opens the URL that the launcher prints, connects, and selects **Apps**.